**Quizlet plugin for Claude: which tools does it expose?**

There are two. The Quizlet listing in the Claude marketplace names them `generate-flashcards` and `get-flashcards-generation-status`. As the names indicate, the first concerns creating flashcards and the second concerns the status of a flashcard generation. These two tools belong to a plugin whose stated purpose is turning any prompt, file or set of notes into flashcards inside Claude, where the user asks for a set on any topic and, in the listing's words, "Quizlet handles the rest."